"Where will the money actually come from?" asks the finance lead of a conference organizer that has just agreed to cover the Claude usage in its event-scheduling software. The software's developer had been about to top up his own balance to be safe.

With Linked billing, a beta feature of Claude Platform OAuth, what can pay depends on the organization that is billed. When your app bills a customer, that is the customer's organization. When another company's app bills you, it is your own. Credit bought in the Claude Console for the billed organization can pay, though some promotional credits can't. If that organization has invoiced billing, it is invoiced for the requests.

So the organizer's account pays for requests whose body contains the field below, sent with the `user-profiles-billing-2026-10-01` beta header and the organizer's profile in `anthropic-user-profile-id`:

```json
{
  "billing_policy": { "bill_to": "user_profile" }
}
```